**`upload_roots` / `uploadRoots`**

`upload_roots` (TypeScript: `uploadRoots`) lists the directories from which Claude may upload files. It is an option of the file policy for the browser toolset, in beta in Anthropic's Python and TypeScript SDKs (`BetaLocalFilePolicy` and `BetaNodeFilePolicy` respectively). For each upload, the SDK resolves the path, following symlinks along the way. Any path that ends up outside the upload roots is refused.